`ant apply` takes agent and environment definitions that are kept as version-controlled files and syncs them to Claude Managed Agents (beta). It is a command of the Anthropic CLI, `ant`, and using it is the recommended way to provision both kinds of resource. The Anthropic Java SDK can also create them, through `client.beta().agents().create` and `client.beta().environments().create`, but that route is meant for cases where provisioning must happen programmatically. Even then, the agent's create call goes in setup and not in the request path.